**Annotated event: the `message_delta` that closes a paused stream**

When a streamed Claude API request uses the Resumable Messages beta (header `resumption-2026-10-08`, on supported models such as `claude-fable-5-2` and `claude-sonnet-5`), the information needed to continue a paused turn arrives near the end of the stream, just before `message_stop`:

```sse
event: message_delta
data: {"type": "message_delta", "delta": {"stop_reason": "max_tokens", "stop_sequence": null, "stop_details": {"type": "max_tokens", "resumption": {"type": "available", "token": "Er0BCkYIBxgC..."}}}, "usage": {"output_tokens": 32768}}
```

**`stop_reason`** says why output stopped, here `max_tokens`. It doesn't say whether the turn is resumable. A stop at `max_tokens`, `server_timeout` or `pause_turn` may come with no token at all.

**`resumption.type`** answers that question. Three values are defined, and more can be added:

- `available` means the turn can be resumed, and a token accompanies it.
- `unavailable` is one of the types seen on a stop that carries no token.
- `available_on_other_model` can show up at a refusal. Resumable Messages allows a second model to take over a refused turn as a fallback. The tool calls in a refused response must not be run.

**`resumption.token`** is the value that lets the next request continue the turn. The sample above is abbreviated. A real token has a size and a lifetime, both set out in the feature's request limits, so a database column or job queue that holds tokens should be designed against those limits.

Plain Python that reads the parsed event compares against the one value that permits resuming:

```python
def token_from(event):
    details = event["delta"].get("stop_details") or {}
    resumption = details.get("resumption") or {}
    if resumption.get("type") == "available":
        return resumption["token"]
    return None
```

A result of `None` sends the caller to `stop_reason` to choose the next step.